Copy first, upgrade second: that order matters for Kubernetes deployments of self-hosted Claude Managed Agents on 0.16.0 or earlier. Say you deleted a session but still want a report that its agent wrote, or a restore lost a session whose files you need. Retrieve them while the old release is up, because the upgrade can remove such sessions' `/workspace` volumes permanently.